Two workspace changes on Claude Platform on AWS start the records of Anthropic personnel viewing your data. The first is attaching a customer-managed key, and the second is enabling Enterprise Frontier Safeguards. Either one affects just the workspace you changed, for organizations with Enterprise Frontier Safeguards or Enterprise Data Controls (a beta on Claude Platform). The recording feature that each change switches on is Access Transparency.